**Ranking large jobs by the money they could earn or save**

To learn which big piece of work, say a cost fix or a new feature, would pay off most, Claude Code can study a repository or an idea in a cloud session. Code, issues, git history and the web are among the sources it uses. The result is a ranking with an estimated value per job, and picking what Claude takes on is left to you. Offered as a public beta on some plans, and not to organizations with the HIPAA configuration, the command is:

```text
/big-bets
```